**The `/fast` command in Claude Code**

`/fast` is the Claude Code command for using Fast mode with Claude Fable 5.2. A user runs it while using Fable 5.2, and it requires Claude Code 2.1.321 or later.

```
/fast
```

Fast mode is a faster setup of the same model that speeds up Fable 5.2's output by as much as 2.5 times. Anthropic announced its availability for this model on November 9, 2026.